**I've always started scripts with `#!/usr/bin/env bash` for portability. Fine for the helper script that Claude Code runs?**

Not in this case. On macOS and Linux, a **Helper script** or **OTLP headers helper script** set in the Enterprise Admin Console for Claude Code in the terminal should begin with the full path of its interpreter rather than `#!/usr/bin/env`. For a Bash script, the first line is:

```bash
#!/bin/bash
```

The interpreter named on that `#!` line is among the things that Claude Code checks before running the script. The developer's account must not be able to change the interpreter, the script, any file that an argument names, or any folder above those files.